**Metaview plugin: field and report tools**

Metaview's plugin for Claude includes three field tools and two report tools among the 16 named on its Claude marketplace listing.

Field tools:

```
list_fields
list_field_values
create_ai_field
```

Report tools:

```
create_report
search_reports
```

Each group contains one tool whose name begins with `create_`. Metaview calls itself "The AI platform for recruiting," and the plugin brings its hiring intelligence into Claude, according to the listing.